# Lab exercise: agent versions in Claude Managed Agents (PHP SDK)

**Setup.** You have a `$client` and an `$agent` returned by `$client->beta->agents->create(...)`. An agent is the stored object that holds a model, system prompt and tools. All calls use the PHP SDK's `beta` namespace.

**Task 1.** Change the system prompt so that the agent always writes tests, and print the resulting version number.

**Task 2.** Print every version of the agent with its timestamp.

**Task 3.** Archive the agent and print when that happened.

**Task 4.** Explain why Task 1 did not edit the original version.

## Solutions

For Task 1, `update` takes the agent ID as its first argument, followed by the version and whichever fields should change. Read the new number from the object it returns.

```php
$updatedAgent = $client->beta->agents->update(
    $agent->id,
    version: $agent->version,
    system: 'You are a helpful coding agent. Always write tests.',
);
echo "New version: {$updatedAgent->version}\n";
```

For Task 2, call `versions->list` and iterate with `pagingEachItem()`. Every item carries `version` and an `updatedAt` date-time object, so it is formatted before printing.

```php
foreach ($client->beta->agents->versions->list($agent->id)->pagingEachItem() as $version) {
    echo "Version {$version->version}: {$version->updatedAt->format(DateTimeInterface::ATOM)}\n";
}
```

For Task 3, `archive` needs only the ID, and its result records the moment in `archivedAt`.

```php
$archived = $client->beta->agents->archive($agent->id);
echo "Archived at: {$archived->archivedAt->format(DateTimeInterface::ATOM)}\n";
```

For Task 4, the answer is that the agent object is immutable per version. A changing update adds a version and leaves the earlier one as it was, which is why Task 2 prints more than one line.